**Having Claude Code listen for notifications from an MCP server**

For Claude to listen during a Claude Code session for channel notifications from particular MCP servers, those servers are listed at launch. Each one is written as `plugin:<name>@<marketplace>`, and several entries are separated by spaces. The user must be authenticated with Anthropic through claude.ai or a Console API key. The CLI flag that takes this list is `--channels`, a research preview feature, as in `claude --channels plugin:my-notifier@my-marketplace`.